**Q: Arguments for `/claim-chart` in the litigation-legal plugin? And what if I skip the mode flag?**

The skill, from Anthropic's anthropics/claude-for-legal repository, lists this argument hint:

```
[--patent | --civil] [--infringement | --invalidity | --review] [--claim <n>] [--count <name>] [--target <slug>]
```

The first group selects the mode: `--patent` produces a patent claim chart and `--civil` produces a civil element chart. The second group holds the three sub-modes of patent mode. If you give neither `--patent` nor `--civil`, the skill tells Claude to ask you which mode you want rather than pick one.